**Two safe ways to share last round's transcripts**

The subagent that proposes edits to a Claude-powered app should see train transcripts and no others. One way is an explicit list of file paths; the other is a scratch directory holding copies of just those files. Both start from the ids in `_state.json.train_ids` and select the previous round's matching `vN/traces/<id>_rep<k>.json` files, and both come with an instruction to leave the rest of `traces/` unread. Pointing this hill-climbing analyzer at the entire directory fails because the eval runner traces all cases, not just train.